`read:org_audit` spans several APIs, but on a new Enterprise Admin API key it spans just one organization. A Claude Enterprise parent organization can hold several linked organizations, and a newly created audit key reaches only the one it is created in. The primary owner, the only person able to create a key with this scope, fixes its reach by choosing that organization.